Adspirer Retail Media Ads, a Claude marketplace plugin for advertising on Amazon Ads and Walmart Connect, is built for agencies and brands alike, according to its listing. It offers multi-account and multi-marketplace management. It provides client reporting across an agency's whole book, meaning all of its clients. Users can also switch between brands and accounts in conversation.